**Briefing: Claude Science moves into Claude**

Anthropic announced on December 15, 2026, that Claude Science, its research product that had run as a standalone app, was moving into Claude on web and desktop. The core features move with it, and the stated aim is to let researchers use Claude Science alongside the other projects and tools they keep in Claude.

*What the product does.* With Claude Science a researcher can search scientific databases, run analyses that last for hours, run GPU jobs on their own computing clusters, and turn raw data into reproducible figures. The code that produced a figure is delivered with the figure, which lets the researcher check how the result was reached.

*What becomes easier.* Anthropic named three practical gains from the move:

- Team and Enterprise users can now share their work, so a colleague can pick up at the point where they left off.
- No separate software has to be installed.
- After setup is complete, a user can check in on a long-running analysis from another computer or from the Claude mobile app.

Sharing was described only for Team and Enterprise plans, while the other two gains were stated without a plan condition.

*Status and cost.* At the time of the announcement, Claude Science was in beta. It is included in paid Claude plans, and Anthropic said there was no change to pricing. The company also said it would keep adding new capabilities built specifically for scientific research.